**Q: Odd result: my two Claude API prompts match on the quality gate, but the partial-credit score differs. Is my eval broken?**

That pattern alone doesn't indicate a bug, because "tied" always refers to a particular metric. Two prompt variants can match on one measure and differ on another.

It happened in a measured ablation of a forced-reasoning ritual, an instruction that requires a reasoning block. One cell used the cleaned prompt opener, and the other used the opener plus the ritual. The cells tied exactly on the held quality gate and landed within 2% on cost, yet the partial-credit diagnostic moved. The ritual was still judged dead weight, at the scale that test could detect.

When you report your result, name the metric that tied and mention the one that shifted.